**Q: What does the amendment-history skill in Anthropic's claude-for-legal repo actually do?**

The amendment-history skill belongs to the commercial-legal plugin, also called the Commercial Counsel plugin, in Anthropic's claude-for-legal GitHub repository. It loads a base agreement together with all of its amendments and reads them in chronological order. From there it does one of two jobs. It can summarize what changed across the whole contract over time, or it can take one specific provision and trace it through every version until it reaches the current controlling language, meaning the wording that governs now. Like everything the Commercial Counsel plugin produces, the result is a draft for attorney review rather than a legal conclusion.